# Worked example: adding an example script to anthropic-sdk-ruby

A developer wants to add a script showing a basic message request with the Anthropic SDK for Ruby. She begins by cloning the repository:

```bash
$ git clone -- 'https://github.com/anthropics/anthropic-sdk-ruby' '<path-to-repo>'
```

Files in `examples/` can be freely edited or added to, so she creates hers there. It opens with the shebang, the frozen string literal comment and a relative require:

```ruby
#!/usr/bin/env ruby
# frozen_string_literal: true

require_relative "../lib/anthropic"

anthropic = Anthropic::Client.new(
  api_key: ENV["ANTHROPIC_API_KEY"]
)

message = anthropic.messages.create(
  max_tokens: 1024,
  messages: [{role: "user", content: "Hello, Claude"}],
  model: Anthropic::Model::CLAUDE_OPUS_5_6
)

puts(message.content)
```

She makes it executable with `chmod +x './examples/<your-example>.rb'` and runs it against the API with `ruby './examples/<your-example>.rb'`.

Next come the checks. `./scripts/lint` runs the linters and type checkers from a separate bundle (`lint/Gemfile` and `lint/Gemfile.lock`), installing its gems if they are missing, and it works on the version in `.ruby-version`, the oldest Ruby that the library supports. `./scripts/format` uses that same bundle to format and fix all lint issues automatically.

For the test suite she first runs `./scripts/mock`, because most tests require a mock server (steady) set up against the OpenAPI spec. She then runs `bundle exec rake test`.

To try her checkout inside her own application, she writes `gem "anthropic", path: "<path-to-repo>"` in its Gemfile. Without a local clone, the alternative is `gem "anthropic", git: "https://github.com/anthropics/anthropic-sdk-ruby"`.